**Q: Half our laptops are still on an older Claude Desktop build. Can I roll out the object-style allowlist entries now and let people update when they get to it?**

Wait until your devices run Claude Desktop 20.3155.0 or later. In Claude Desktop on third-party (3P), earlier versions ignore both object entries and `$packageManagers` in `allowedEgressHosts`, the egress allowlist. An object entry looks like this:

```json
{ "host": "*", "tools": ["WebFetch"] }
```

If an earlier version reads a list that holds nothing else, it treats the list as empty. Shell commands and Web Fetch in the Claude tab then reach no host, and Claude can open no site in the built-in browser. The Enterprise Admin Console behaves differently: it sends an earlier version no objects, so an objects-only list arrives as no list, and nothing limits the built-in browser.